At a recording studio, a developer plans a recurring cloud job in which Claude operates an engineer's workstation each night to tidy session folders. The admin toggle that would permit it can't be switched on.

That toggle is Computer access, which lets Claude use a member's computer in cloud runs of scheduled tasks and in chats on the web or in the mobile apps. The studio runs Claude Enterprise with customer-managed encryption keys (CMEK), meaning its own key encrypts its data, and in a CMEK organization Computer access is off and can't be turned on.

Two neighboring cases are separate. The setting doesn't govern chats in Claude Desktop on that computer. Claude in Chrome, which lets Claude use a member's browser, has its own setting, reached from the Claude in Chrome item under **Organization settings** in claude.ai.